**How a tool round is written into the conversation history**

A chatbot that connects Claude to Model Context Protocol (MCP) servers may need several exchanges to answer one question, because Claude can ask for tools, read the results and ask again. Every completed round adds two entries to the history, in order: Claude's reply under the `assistant` role, then all the collected `tool_result` blocks under the `user` role.

```typescript
this.messages.push({ role: "assistant", content: response.content });
this.messages.push({ role: "user", content: toolResults });
```

In the TypeScript "Build an MCP client" tutorial (MCP docs, 2026-07-28), this Messages API loop lives in the method named `processQuery`.